**Questions to settle before pointing Binder Gauntlet at a new target**

These answers come from the guide to Binder Gauntlet, the de novo miniprotein binder skill in `anthropics/life-sciences`.

*Is my project in scope?* The guide places binder design against a human therapeutic target with open-source tools under its program's Standard Use grant, as mainstream discovery computational biology. "Bioinformatics, computational biology, and research data infrastructure" and "Drug and countermeasure discovery and preclinical support" are the closest published categories. Your organisation's declared and approved use case is what decides the question for your work.

*What if the target is a toxin or a pathogen protein?* That is a different project, as is anything your institution handles under enhanced containment. Ask your program contact before declaring it, and do not run it under this guide's statement. The guide's own workflow does not need the High-risk Use add-on.

*What changes in the brief?* It is the same brief, filled with your construct, structures, reference panel and constraints. Controls go first, because a screen unable to separate the known partner from a shuffled sequence tells you little about designs. Some misses are to be expected when the known binders are antibodies.

*Can I switch an accelerated tool's mode?* Yes, provided the controls use that mode as well. The need arises when a tool from the accelerated release prints `NOT ACTIVE` and exits with code 3, which means the kit's mode cannot start on the machine. Kits never fall back silently to the unmodified tool. The line gives the reason, and most kits offer `bash run.sh check` as a dry run.

*Will the validation dossier include Rosetta or FoldX energies?* Only after you add the tools to your image and to `TOOLS.md`, the file of tool commands. Until then they stay under "not checked", together with dedicated aggregation, solubility and T-cell-epitope predictors.